**`IZoomVideoSDKRecordingHelper` methods in the Zoom Video SDK for Windows**

`IZoomVideoSDKRecordingHelper` is the interface for controlling cloud recording in the Zoom Video SDK for Windows. The Zoom plugin's guide (anthropics/knowledge-work-plugins) lists six methods, of which five return `ZoomVideoSDKErrors` and one returns `RecordingStatus`.

| Method | Returns | Description |
|---|---|---|
| `canStartRecording()` | `ZoomVideoSDKErrors` | Check if can start |
| `startCloudRecording()` | `ZoomVideoSDKErrors` | Start recording |
| `stopCloudRecording()` | `ZoomVideoSDKErrors` | Stop recording |
| `pauseCloudRecording()` | `ZoomVideoSDKErrors` | Pause recording |
| `resumeCloudRecording()` | `ZoomVideoSDKErrors` | Resume recording |
| `getCloudRecordingStatus()` | `RecordingStatus` | Get current status |